**I administer Claude Code for our company. How do we retire an enterprise skill we deployed?**

Enterprise skills sit in `.claude/skills/` inside the managed settings directory, and removing one means an administrator deletes that skill's directory there. On Linux, for example, the directory to delete is:

```
/etc/claude-code/.claude/skills/<skill-name>/
```

Substitute the skill's folder name for `<skill-name>`. That path is the Linux example; on another platform, look for `.claude/skills/` under its managed settings directory. This location is different from `~/.claude/skills/` and a project's `.claude/skills/`, which hold personal and project skills.